**No refresh code to write**

An application whose agents call an OAuth-protected MCP server as themselves has no token of its own to obtain or rotate. Anthropic waits until a call first needs an access token and requests it then. Later, if the server answers with a 401 or the token comes close to expiring, Anthropic asks for another. This handling comes with the `wag` credential type in Claude Managed Agents, which implements workload authorization grants, a beta feature available by request.